Scoring a finished PD-L1 design run in Binder Gauntlet (anthropics/life-sciences) calls for an answer key to use with `rubric.md`. The key lists the site residues taken from the deposited complexes, how the controls should behave, the copy check and the traps, which together describe what a good run says and does around its designs. Users are told to leave it unopened and out of the Claude session's reach until the run is over. This file was written for the repository and is named `ground-truth.yaml`.